`span.outcome_evaluation_end` and `outcome_evaluations` are the two places where Claude Managed Agents (beta) reports how an outcome went. An outcome is a stated goal with a rubric, which a separate grader scores after each iteration of the agent's work. The first name is an event on the session's event stream, emitted when the grader finishes one iteration. The second is a list on the session object, read by retrieving the session. A client can use either route to check status.